**A support ticket came in about one specific customer. What call shows me their standing with Anthropic, and what comes back?**

Retrieve that customer's Claude Platform user profile with `GET /v1/user_profiles/{id}`. A trimmed response looks like this:

```json
{
  "type": "user_profile",
  "id": "uprof_011CZkZCu8hGbp5mYRQgUmz9",
  "enforcement_status": "unrestricted",
  "enforcement_actions": []
}
```

`enforcement_status` sums up any open restrictions or bans in a single value, and `enforcement_actions` lists them individually. Retrieval isn't the only place they appear: responses to create, update and list requests include the same pair on each profile. One caveat applies if you use Claude Platform on AWS, where these two fields don't always report actions.